**Reading a silent Slack thread after you give Claude a task**

A minute passes after your request to Claude Tag and no reply has arrived. For a long task that is normal, since the first response can need a minute or longer. If the job has several steps, a checklist that Claude keeps current shows its progress. To confirm that Claude has taken the task and is busy rather than stalled, look at the bottom of the thread for the working indicator.